Two hundred new support agents join a hotel chain's Claude Enterprise organization next month, and the developer handling onboarding wants one API call that gives their whole group the same monthly ceiling. He has been searching for a way to target a group or the entire company.

The Spend Limits API has no such write. It is limited to per-user overrides, caps on individual members, created with `POST /v1/organizations/spend_limits` and a scope like `{"type": "user", "user_id": "user_01AbCdEfGh"}`. Defaults for a group, a seat tier or the organization are configured in claude.ai Organization settings instead.

So the group default goes into Organization settings, and the API handles exceptions, such as a shift lead who needs more. `GET /v1/organizations/spend_limits/effective` reads the cap that applies to each member. The API serves Claude Enterprise organizations only, not Claude Console organizations, and needs an Enterprise Admin API key with `read:spend_limits` or `write:spend_limits` as the call requires.